**Claude Code on Pro, Max and Ultra plans**

Claude Code, the product that puts Claude in the terminal to write, review, and ship code, works with a Pro plan, a Max plan, or an Ultra plan. Any one of these three Claude plans can be used with it. The Claude Help Center covers Pro, Max, and Ultra together in a single article about using Claude Code, and treats Team and Enterprise plans in a separate one.